A patent-search tool routes all of its Claude API traffic through one internal gateway. The engineer who owns it must decide what to add so that a law firm's searches are charged to the firm's own Claude organization.

Linked billing, in beta on the Claude API, does this with three additions to a request sent by the app's operator service account, the non-human account that bills linked customers:

1. The `anthropic-user-profile-id` header names the firm's user profile, the record that stands for that customer.
2. The body selects the customer as payer.
3. The request carries the beta header `user-profiles-billing-2026-10-01`.

```json
{
  "billing_policy": { "bill_to": "user_profile" }
}
```

The beta header is tied to the `billing_policy` field. Gateway traffic that doesn't send that field can go without it, and the tool's maker pays for those requests.